**Finding out what a published artifact can do at runtime**

A published artifact may be able to call your connectors or offer a file download. Abilities like these are its runtime capabilities. To load the reference that covers them into a Claude Code session, along with which ones are available to your account, run the bundled skill `/artifact-capabilities`. It may be absent from your command menu, because it is offered in some, not all, of the sessions that have artifacts.